Two engineers at a drone-survey firm disagree about where to build their roof-damage agent. It must study each inspection record before choosing which to pull next. One wants the Messages API and expects to hunt for a switch; the other prefers Managed Agents and worries that the behavior might be missing there.

Both products offer it. The behavior is interleaved thinking: after a tool returns, Claude can reason about the result before it calls again or answers. In either case it comes as part of adaptive thinking.

The difference lies in how it is enabled. On the Messages API, interleaved thinking is on by default. In Managed Agents it is always on, since Managed Agents sets adaptive thinking itself. On the Claude API, a model such as Claude Sonnet 5.6 is listed as available for both products.